A head of design at a furniture company keeps her team's thinking on shared Miro whiteboards, and she wants Claude to work with those boards directly instead of having her paste their contents into a chat. The Miro connector on the claude.com marketplace is made for this. Its listing carries the tagline "Access and create new content on Miro boards", and that line names its two jobs: reaching what already exists and making something new. Once Claude is connected to Miro, it can summarize existing boards or build new ones from scratch. She adds it from the marketplace page with the "Add to Claude" button. After that, she can ask Claude for a summary of last quarter's concept board, or ask it to start a fresh board for an upcoming chair line.